Showing a repository's current status and recent commits inside a Claude Code slash command prompt is done by running git from the command file itself. Each labelled line executes a command and embeds what it prints, while the `allowed-tools` field, which restricts tool access, is set to `Bash(git:*)`.

```markdown
---
description: Show Git status
allowed-tools: Bash(git:*)
---

Current status: !`git status`
Recent commits: !`git log --oneline -5`
```

The plugin-dev command-development skill in anthropics/claude-plugins-official calls this example Command with Bash Execution.